**Claude Tag product value: hyphen or underscore?**

It depends on which API produced the data. The legacy Claude Enterprise usage and cost reports label Claude Tag usage `product: "claude-tag"`, with a hyphen. The Usage and Cost Analytics API (beta) labels it `product: "claude_tag"`, with an underscore. On the request side the newer API is lenient: its `products[]` filter accepts either spelling, so an existing `products[]=claude-tag` filter still works after you migrate. Code that reads responses does need an update, and a table that stores results from both APIs will contain both spellings unless you normalize them.